Schema mismatches are rare with Claude API structured outputs, the feature that makes Claude's response follow a JSON schema, but they aren't guaranteed to be free of charge. A request might be billed even when Claude isn't able to match the schema. On models later than Claude 5.5, a stop reason on the response can indicate that this case occurred.